**Will Claude's reasoning survive a turn answered by a third-party model?**

It will: Claude's earlier thinking stays valid after a different provider's model replies. On models with preserved thinking, such as Claude Sonnet 5.6, a thinking block is tied to whatever came before it, and a turn added last changes none of that. Place the outside model's turn after the existing messages, and express its reply and tool calls as `text` and `tool_use` content.